**Who decides the verdict for model-scored graders**

Two grader types in a Claude Code plugin eval, `llm` and `baseline`, rely on a second model to pass or fail Claude's output. Left alone, `claude plugin eval` hands that job to the model Claude Code uses for background tasks. A plugin author who wants to pick the judge personally can override this default on the command line by passing `--judge-model sonnet`, or by giving `--judge-model` a full model ID.